**What do I actually type to use the Atlan plugin in Claude Code? Is there a special syntax?**

You write plain natural language prompts once you have installed the plugin and authenticated with `/mcp`. The marketplace listing for the Atlan data catalog plugin gives these examples:

- "Search for all tables related to customer revenue"
- "Show me the upstream lineage for the orders_fact table"
- "Create a glossary term called 'Monthly Active Users' with a definition"
- "Set the certification status of the payments table to VERIFIED"
- "Create a data quality rule to check for null values in the email column"
- "List all data products in the Finance domain"